A 3-step email sequence, drafted for a table and written in the user's voice, is what one component of the Meerko plugin produces according to its Claude marketplace listing. Meerko is described as "the open-source outbound engine" for finding and emailing B2B leads. The component responsible for this draft is write-sequence, one of five in the plugin that use the Meerko MCP (Model Context Protocol) server.